**Should I edit System when a new rule comes up on turn five?**

*I've used the Claude API for ages, and in my head system text lives only in the top-level `System` parameter. So to add a rule on turn five of a C# conversation, I rewrite `System`, correct?*

The Anthropic C# SDK has a message type for this case, so `System` stays as it was. A mid-conversation system message is an instruction placed inside the `Messages` list as a `SystemMessageParam`. It goes right after a user message, and it is either the last entry in the list or followed by an assistant turn.

```csharp
messages.Add(new UserMessageParam { Content = "Draft the second chapter." });
messages.Add(new SystemMessageParam { Content = "Use British spelling from here on." });
```

Send the next request with this list and the original `System` value.